The editor of a cooking channel has a recipe video in her MegaScenes library that looks soft. Its narration is already timed to each cut, so she worries that enlarging it could change the running time, drop the audio, or repaint the cook's hands and the food into something that was never filmed.

HD Video Upscaler, a plugin in the Claude marketplace, addresses those concerns in its listing. It uses Topaz or SeedVR2 upscalers, the tools that do the enlarging, and the listing says they "sharpen the existing footage without redrawing it." The listing also states that the video keeps its length, sound and frame rate. By that description, the editor's narration, timing and motion stay as they were while the picture is upscaled 2x or 4x, or to 1080p, 1440p or 2160p. The result is saved back to her library.